**401 Unauthorized in Claude for M365**

401 Unauthorized, "Authentication failed", and "Invalid authentication token" all carry the same meaning in the Claude for M365 Office add-ins on a third-party platform: the auth token is invalid or expired. Third-party platforms here are Amazon Bedrock, Google Cloud Vertex AI, Microsoft Foundry, and LLM gateways such as LiteLLM, Portkey, or Kong. For a connection through an LLM gateway, the step to take is confirming the token with the IT team.